**Claude 4 era additions and removals in Anthropic's TypeScript SDK**

Older deprecated models were dropped from Anthropic's TypeScript SDK on 2025-08-05, in the release that also introduced `claude-opus-4-1-20250805`, numbered 0.58.0. The Claude 4 models themselves had arrived earlier, on 2025-05-22. That date also marked the addition of the connector for MCP (Model Context Protocol), the code execution tool and the Files API, all of which shipped together in `anthropic-sdk-typescript` 0.52.0.